**Decision guide: which part of Section 7 applies?**

In the clinical-trial-protocol skill from Anthropic's anthropics/healthcare repository, Claude writes protocol Section 7, Study Intervention Discontinuation and Participant Discontinuation/Withdrawal, as three subsections targeted at 80 lines. Two questions separate subsection 7.1 from subsection 7.2.

**Does any withdrawal criterion apply?** The skill lists five:

- Consent is withdrawn for all study procedures.
- The participant is lost to follow-up, meaning that documented attempts at contact have failed.
- The investigator finds a safety concern that requires immediate study discontinuation.
- The sponsor terminates the entire study.
- The participant dies.

*If so, use 7.2, withdrawal from the study, which ends all participation.* Record the specific reason in the electronic case report form (eCRF) and encourage a safety follow-up visit. Include the data collected up to withdrawal in the analyses, and keep the participant in the intent-to-treat (ITT) population. Do not replace the participant unless the protocol specifies otherwise.

**Is the participant stopping treatment while staying in follow-up?**

*If so, use 7.1, discontinuation of study intervention.* Continue monitoring adverse events for 30 days after the last dose, and for longer with devices or long-acting agents. Keep the scheduled visits in the Schedule of Activities and the primary and secondary endpoint assessments. Collect survival status when survival is an endpoint, complete the end-of-treatment visit, and document in the eCRF why the intervention was stopped.

Protocols generated by the skill are preliminary and do not constitute an FDA or IRB determination or approval.